On templates, the `onboarding` skill of Claude for Manufacturing gives Claude a firm rule: "Derive the structure from a real example, never from a generic version." Claude asks for one real example of each document and works out the shape from it. The stated reason is that a customer-required 8D has a contractual shape, and a plausible-looking substitute is worse than an admitted gap. Users can defer templates freely, and Claude should not imply urgency. A plant that hasn't yet run a trade study, for instance, has no reason to produce a trade study memo template on day one.